The workspace of a Claude API request or Managed Agents session decides which observability platforms get its OpenTelemetry spans. The API looks at the workspace where the work runs and delivers to each destination (a configured OTLP endpoint) that is enabled and covers it. If one enabled destination is set to **All** and another lists that workspace under **Selected**, both receive the spans.